Charging a particular Claude request to a customer takes an explicit marking on that request. The platform identifies the customer by profile ID (each paying customer organization has one user profile), includes the billing beta header, and sets `bill_to` to `user_profile`. Leaving the marking off means that the platform pays for the usage itself. In Anthropic's linked billing beta, the `bill_to` value is sent as part of `billing_policy`.